**Concurrency cap for workflow agents: per run or per session? Self-hosted Claude Managed Agents.**

Both exist, as two settings in the server's settings file for dynamic workflows (beta), the feature where an agent's script starts many agents as a background run.

- `workflows.max_live_threads_per_run` limits how many agents work at once in each new run.
- `workflows.max_live_threads` limits how many work at once across all of a session's runs.

Lower them and apply the change. The benefit is a smaller overrun of the session budget: when a session reaches its budget, each running agent finishes its current model request, so fewer simultaneous agents means less spending past the limit.